**Worked example: giving a developer team Claude Code on a usage-based Claude Enterprise plan**

An administrator at a company on a usage-based Claude Enterprise plan wants three developers to start using Claude Code. Priya holds a Chat + Code seat, Tomás holds a Claude Enterprise seat, and Wen holds a Chat seat.

**Step 1: sort out seats.** The administrator goes to Organization settings > Members in the Claude Enterprise admin console. Among usage-based seat types, Chat + Code and Claude Enterprise include Claude Code, while Chat does not. Priya and Tomás are already covered. Wen needs a seat type that includes Claude Code before she can use it.

**Step 2: decide on spend limits.** Usage-based plans allow spend limits at three levels: the whole organization, groups, or individual members. The company has set none so far, and with none set, spend isn't capped. The administrator sets a limit for the group that the developers belong to.

**Step 3: send install instructions.** Priya works on macOS, Tomás on Linux and Wen in WSL. One command serves all three environments:

```bash
curl -fsSL https://claude.ai/install.sh | bash
```

A colleague on Windows with PowerShell would run a different command:

```powershell
irm https://claude.ai/install.ps1 | iex
```

**Step 4: connect the accounts.** Each developer types `claude` in the terminal, selects "Claude account with subscription", and signs in through Enterprise single sign-on (SSO) with corporate credentials. The seat subscription links to Claude Code automatically once authentication succeeds.